A help desk technician is getting tickets from staff who moved to new laptops with a zip file. The theme and language differ from before, linked services are disconnected, and earlier tool approvals are gone. He wants a checklist of what is normal.

An export from Claude Desktop on third-party (3P) leaves these items behind, so users set them up again on the new device:

- Sign-ins, saved API keys, and connectors
- Tool permissions such as **Always allow** and **Blocked**
- Desktop extensions and marketplaces
- Plugins other than those the user uploaded, and plugin settings
- Environment variables for Code sessions
- App preferences such as language, theme, and notifications

The checklist should stress **Blocked**, because tools of local MCP servers that a user blocked on the old device aren't blocked on the new one. Some preferences, such as keep-awake settings and prompt suggestions, do move.